A read-only credential in a Claude Tag Bundle has paths that appear only in claude.ai. This makes it an exception to the usual way of getting current path text, which is to read the credential. The Activity Feed doesn't supply those paths either, because no credential event or rule event holds the text of a path prefix or path pattern. The Claude Tag API is in beta and available to Claude Enterprise organizations only.